Shutting down an async tools loop on the Claude Messages API involves no request, yet it still updates the history for a later resend. Whether the loop ended cleanly or failed, record the real results of calls that just completed, and give the unfinished ones `"status": "failed"` with a note that the outcome is unknown. Then halt the background work. Your slow tools must cooperate: each has its own time limit and quits, along with its child processes, when the stop event is set. In Python, with a `threading.Event` named `stop` and a `ThreadPoolExecutor`, the halt is:

```python
stop.set()
executor.shutdown(wait=False, cancel_futures=True)
```